Working through a generic speed checklist, the developer of a fitness app reaches a tip about limiting output and plans to lower `max_tokens` step by step until the Claude API's workout tips arrive faster.

On the Claude API, `max_tokens` should serve only as a backstop, even where general latency advice suggests it as an output limit. It is a stop: the API enforces it on one response, and the model can't see it or pace itself to it. When the stop fires, it costs an answer. With thinking on, it also covers thinking and tool calls, so a low value can end the request before any text exists.

The developer should set it above what healthy replies need and count how many recorded requests it would have ended. A stop set there rarely moves median (p50) or p90 latency, and it is judged on the worst case.